**Q: I'm building error handling for project tags in the Claude API. Which error codes should I expect?**

The beta Project Tag Keys reference for the Claude API documents seven error codes, and every one of them uses HTTP status 400:

- `tag_key_archived`
- `tag_key_not_list`
- `tag_value_archived`
- `tag_value_not_on_list`
- `too_many_listed_tag_values`
- `too_many_unlisted_tag_values`
- `unknown_tag_key`

Because the status is identical across all seven, the `error_code` is what tells them apart. Each code has its own `details` object type that carries the `error_code`. For `tag_key_archived` the type is `BetaTagKeyArchivedErrorDetails`, and for `unknown_tag_key` it is `BetaUnknownTagKeyErrorDetails`. The other five follow the same naming pattern, such as `BetaTagValueNotOnListErrorDetails`.